A two-person startup has no servers of its own, so Lena pays an outside service to host the environment where Claude Code runs. Her cofounder assumes the vendor has taken care of isolation and that nothing is left to check.

Several managed sandbox and remote execution services can host a Claude Code container, but hosting does not remove the review. The checklist is the same as for any container the team operates itself:

* **Writable mounts**: review what is mounted writable. A session that can write to the project directory can change the code in it.
* **Credentials**: review which credentials and tokens are reachable inside the container.
* **Network egress**: review what the outbound network policy allows. A session that can reach the network can leak data Claude can read.

Lena should answer all three questions for the hosted container just as she would for one on her own hardware.